**Client registration for Claude Tag's grant request**

Claude Tag's grant request, the JWT bearer grant Claude sends to an OAuth 2.0 authorization server you have connected, contains neither a `client_id` nor a `client_secret`. On your server, register one client for Anthropic's issuer and let it accept this grant without client authentication. Other organizations are kept out by the subject check, which is your server's confirmation that each identity token belongs to your organization. Two transport limits apply as well: the request doesn't follow redirects, and the exchange has about 10 seconds to complete.